**Q: Is there an example somewhere of a Claude agent that looks things up in my own documents using LangChain? I'm not sure which pieces I'd need.**

Yes. The Claude Cookbook has a Python tutorial called "Claude RAG agents with LangChain v1", written by James Briggs and published on March 14, 2024. RAG stands for retrieval-augmented generation: the agent fetches relevant text from a knowledge base and uses it to answer.

Four pieces work together in that tutorial. LangChain v1 provides the agent framework. Claude is the LLM. Voyage AI produces the knowledge embeddings, which are vector representations of the text. Pinecone powers the knowledge retrieval. Its sample knowledge base is a set of AI research papers from ArXiv, so expect that data when you run it as written.